Mechanics at a bicycle repair chain ask an assistant about part compatibility. The full tables span decades of components, and the developer kept only the most popular brands out of worry that the rest would crowd the context window. Questions about older bikes now go unanswered.

That trimming is unnecessary with an Agent Skill, a directory made of a `SKILL.md` instruction file and whatever resources the author adds. Reference files, data, and documentation in the directory consume no context tokens until Claude reads them. Complete API docs, extensive examples, and large datasets can all be included with no context penalty before access.

The developer can restore every table and point to them from `SKILL.md`. A file does use tokens once it is read, so organizing by domain, for example `reference/brakes.md` and `reference/drivetrains.md`, lets Claude load what the task requires.